While moving a ski resort conditions app from `web_search_20250305` to a newer version of Claude's web search tool, a developer fills in the pull request template, which asks what else changes with the upgrade.

One change concerns data handling. Starting with `web_search_20260209`, the tool uses dynamic filtering, in which Claude writes and runs code that filters search results before they reach the context window. For that reason, `web_search_20260209` and later versions are by default not eligible for Legacy ZDR (zero data retention), EFS ZDR or HIPAA readiness.

Dynamic filtering can be switched off. In the Messages API request, the developer adds this setting to the `web_search` tool in `tools`:

```json
"allowed_callers": ["direct"]
```

The pull request note can then say either that filtering is on and the default ineligibility applies, or that filtering has been turned off with this setting.